"It felt about as good with less thinking" is all the evidence a hiking-route describer's developer has after trying a few prompts by hand, each worded slightly differently. He wants numbers before changing what production sends to the Claude API.

The measurement that fits is an effort sweep. On a model that exposes an effort parameter, one fixed sample of requests is replayed at each effort level, and every level is scored on pass rate and mean cost. One model serves all the cells, and the requests are byte-identical apart from `output_config.effort`:

```json
"output_config": {"effort": "medium"}
```

```json
"output_config": {"effort": "high"}
```

Any other edit, even a reworded line in the prompt, makes the comparison dishonest. He uses only levels that the model accepts with his `thinking` setting, gives each level a separate session, and includes a route known to be hard.